To see every cron job that Claude Code has scheduled, both the durable ones saved in `.claude/scheduled_tasks.json` and the session-only ones created during the current session, Claude calls a single tool with an empty object as input. No filter or argument exists to pass. The TypeScript Agent SDK package `@anthropic-ai/claude-agent-sdk` declares that input as `type CronListInput = {}`, and the tool's name is `CronList`.